**`auth: {}` for a `vertex` upstream on GKE, Cloud Run and GCE**

`auth: {}` on a Claude apps gateway's `vertex` upstream (Google Cloud's Agent Platform) picks up credentials from the Google Cloud environment. On GKE with Workload Identity, bind a GCP service account to the gateway's Kubernetes service account (KSA) and annotate the KSA:

```yaml
iam.gke.io/gcp-service-account: claude-gateway@<proj>.iam.gserviceaccount.com
```

On Cloud Run or GCE, set the service's service account to one that has `roles/aiplatform.user`. In each case the empty block in `gateway.yaml` finds the identity.